# Worked example: Pluto sets visibility for Claude Enterprise

Pluto is an example company with several units rolling out Claude Enterprise. One unit, Payments & Trust, required a shorter retention window than the other units would have chosen. Retention is how long conversation content is kept before deletion.

**Could only Payments & Trust get the short window?** No. Retention applies to the whole organization, so where a regulated function needs a shorter window than everyone else wants, everyone gets the shorter one. An organization in this position should name the trade-off to the affected teams so that they are aware of it.

**Who chose the number?** Pluto's risk owner set organization-wide retention to the shorter figure. This matches the usual posture for organizations handling regulated data. The window is typically set against regulatory and contractual obligations in place of the general data policy, the call belongs to the risk owner, and the regulated group's number becomes the organization's number. Under that posture the Compliance API, the record carrying conversation content and audit log events, is expected and no longer optional.

**Who turned on the record?** Both retention and the Compliance API are set in Organization settings, and enabling the Compliance API is the Primary Owner's job. Pluto's Primary Owner enabled it before general rollout and routed it into the security review that Pluto already runs, so a named reviewer reads it as part of an existing process.

**What about the other surfaces?** Pluto's Cowork and Claude Code sessions fall under the Compliance API's coverage, which is generally available for Enterprise customers. Their operational telemetry exports to the observability stack that Pluto's Platform unit already runs.